**Do I need a new key or scope to get Claude in Chrome transcripts from the Compliance API?**

No new credential type is involved. On September 18, 2026, the Compliance API's local session endpoints, which cover sessions on users' machines, began also returning transcripts of Claude in Chrome sessions. You call them with your existing Compliance Access Key and the `read:compliance_user_data` scope. To pick out those sessions, look for the `product_surface` value `claude_in_chrome`. Two conditions came with the release: it was in beta, and it was for Claude Enterprise organizations. If your code handles each `product_surface` value explicitly, add a case for this one.